Tenants of an apartment complex report repairs through a chat window. One writes that the radiator in unit 4B is leaking, then asks how soon someone can come. The second request arrives at Claude with no unit and no leak in it, because the code sends only the newest line.

The Claude Messages API is stateless: it keeps nothing about a conversation from one call to the next. Each request must carry the full history in `messages`. The exception is an application that uses a message thread. In the Anthropic Python SDK, the second call looks like this:

```python
import anthropic

client = anthropic.Anthropic()
response = client.messages.create(
    model="claude-opus-5-6",
    max_tokens=1024,
    messages=[
        {"role": "user", "content": "The radiator in unit 4B is leaking."},
        {"role": "assistant", "content": "Is water reaching the floor?"},
        {"role": "user", "content": "Yes. How soon can someone come?"},
    ],
)
```

Both sides of the exchange go back, in the order they happened.